InvokeModel is the API through which the tool search tool is available on Amazon Bedrock's bedrock-runtime. The Converse API does not offer it. The tool search tool lets Claude 4.5 and later models search a catalog of tool definitions and load only the ones needed, and its availability on bedrock-runtime is stable, subject to this one restriction on which API carries the request.